**Q: To cut duplication I want a single Go function that builds the OAuth struct for both adding and rotating a vault credential. Will one struct serve both calls?**

It won't, because the Go SDK's beta types for Claude Managed Agents differ at all three levels of an MCP OAuth credential.

For `client.Beta.Vaults.Credentials.New`:

- `BetaVaultCredentialNewParamsAuthUnion`
- `BetaManagedAgentsMCPOAuthCreateParams`
- `BetaManagedAgentsMCPOAuthRefreshParams`

For `client.Beta.Vaults.Credentials.Update`:

- `BetaVaultCredentialUpdateParamsAuthUnion`
- `BetaManagedAgentsMCPOAuthUpdateParams`
- `BetaManagedAgentsMCPOAuthRefreshUpdateParams`

The token fields change form as well. Creation takes bare strings, as in `AccessToken: "xoxp-..."` and `RefreshToken: "xoxe-1-..."`. An update wraps them: `AccessToken: anthropic.String("xoxp-new-...")` and `RefreshToken: anthropic.String("xoxe-1-new-...")`. Write two builders, one per call. Both unions do name the OAuth variant `OfMCPOAuth`.